Predicted questions are no guarantee of what a law professor will ask, because a real cold-call in class can go anywhere and professors surprise students. A student drilling on such predictions is working from patterns, not from a stand-in for the professor. The `cold-call-prep` skill in Anthropic's claude-for-legal Law Student plugin states this limit about itself.